Yuki maintains a worker that handles jobs from an environment on the Claude API. She is adding an "I'm still here" signal for the job in hand, and she has copied her acknowledgement code, including its result type, as a starting point.

The method she needs is `heartbeat`, in the Anthropic TypeScript SDK's beta namespace `client.beta.environments.work`:

```ts
client.beta.environments.work.heartbeat(workID, { ...params });
// POST /v1/environments/{environment_id}/work/{work_id}/heartbeat
// returns BetaSelfHostedWorkHeartbeatResponse
```

Like `ack`, it is a POST that takes the work ID first and the request parameters second. The result type is where the copied code goes wrong: `ack` returns `BetaSelfHostedWork`, whereas `heartbeat` returns its own type, `BetaSelfHostedWorkHeartbeatResponse`. Yuki updates the annotation on her variable to match.